**Q: I created `/etc/claude/environment-secret` as root, and my Claude Code self-hosted runner, which runs under a separate account, dies right away with `error: Failed to read environment secret file <path> (EACCES: permission denied, open '<path>')`. Doesn't the file have to live in `/etc/claude`?**

A: It doesn't; any path the runner process can read works. The file you made is readable only by the user who created it, so a runner running as someone else exits with that error. Redo both steps as the runner's user, substituting a directory that user can write to:

```bash
mkdir -p <secret-dir>
(umask 077 && cat > <secret-dir>/environment-secret)
```

Paste the secret, press Enter, then Ctrl-D. Give that same path to `--environment-secret-file` when you run `claude self-hosted-runner`. Self-hosted environments are in public beta on Team and Enterprise plans.